Helm is the baseline for Claude Enterprise MCP tunnel troubleshooting on Kubernetes: its commands use `values.yaml` and the name `mcp-tunnel`. Installs managed with Argo CD or `kubectl apply`, Kustomize included, borrow the Helm instructions wherever their own tool has none. Docker Compose commands run in the install's deployment directory. An install that was given another install name puts that name in place of `mcp-tunnel` in each step and command, including those on linked pages. A step that states something different overrides these defaults.